A jewellery maker has filmed a new clip of a pendant turning in daylight. The clip on her Etsy listing is old and dim, and she wants the new one in its place. She is also unsure what kind of video Etsy will take.

Both questions belong to `add-listing-videos`, one of five skills in the Bulk Photo & Video Upload for Etsy plugin from the Claude marketplace. The skill adds a video to an Etsy listing from the computer or from a link, or swaps the video that is already there. It is meant for when a seller wants to upload, replace or remove a listing video, or asks what video Etsy accepts. Her new clip is saved on her computer, so the skill can take it from there and swap it for the old one.